Withheld, in the title of a Claude Approvals check during observe mode, means that Approvals is holding back a passing check. One example cause is another open pull request with the same latest commit. The check's summary explains what clears it. Observe mode, in which the check normally ends neutral, has a second exception: a pull request that targets a branch other than the default gets no check, unless it changes a policy or classifier file.